`ant auth logout` has two forms for ending an admin session in Claude Platform's `ant` CLI:

```bash
ant auth logout --profile admin
ant auth logout --all
```

The first revokes the `admin` profile's tokens on the server and deletes its credential, which would otherwise remain on disk after a switch to another profile. The second revokes tokens and removes every profile and credential. Use `--all` when the admin profile is the only profile you have, so that it doesn't stay active.